**My Claude Cowork briefings are decent but don't sound like me, and I'm never sure which parts to double-check. How can I improve the draft?**

Each problem has a simple remedy. For style, find an example you like and drop it into your working folder, such as the Daily folder where the briefings are saved. Claude then matches its structure and voice. For review, add this line to your prompt:

```
flag anything you're not confident about
```

Claude will mark the points it's unsure of, which tells you where to look first when you go through the draft.